Every quarter, Yuki rewrites the script that steers her agents through a museum's collection records, because the steps change each time. She would like the lead agent to write that program for itself and have it call on her saved cataloguing agent.

That's what `workflows` does in a `multiagent_20261001` configuration of Claude Managed Agents (beta). With it enabled, the agent can start workflow runs, and each run follows a plan, which is a program the agent writes. A plan can use predefined agents, meaning the saved agents in `predefined_agents`, and inline agents, which the plan defines itself and which are not saved.

```json
"multiagent": {
  "type": "multiagent_20261001",
  "workflows": {
    "type": "enabled",
    "predefined_agents": ["CATALOGUER_AGENT_ID"]
  }
}
```

She replaces the placeholder ID and sends `POST /v1/agents` with `anthropic-beta: managed-agents-2026-04-01`. Both `workflows` and its `inline_agents` setting default to enabled.